**Q: What is Claude supposed to say if I'm on claude.ai and ask QuickDesign to make me a video?**

The quickdesign skill gives Claude three steps for image or video requests from claude.ai users. Claude first confirms what you want. Next it explains that generation is currently CLI-only and that Phase 2 of QuickDesign's MCP rollout will bring it. Finally it offers three alternatives. One is to install the CLI and run it locally:

```bash
npm install -g @quickdesign/cli
quickdesign init
```

Another is to open a Claude Code session, if you have Claude Code. The last is to wait for Phase 2 if you prefer to keep using claude.ai.